While testing an internal usage report for an online furniture store, a developer finishes a Claude Code session at 14:00 and queries the numbers at 14:10. His session is missing, and he starts hunting for a bug in his script.

The script is probably fine. Data in the Claude Code Analytics API, the Admin API endpoint that reports daily Claude Code usage, typically appears within 1 hour after the user's activity completes. Responses also include only data that is more than 1 hour old. That cutoff is deliberate: it keeps results consistent when a client pages through records with the `next_page` cursor.

He should wait until more than an hour has passed and then repeat the request to `/v1/organizations/usage_report/claude_code` with the same `starting_at` date. A scheduled job that wants a full day's activity should likewise run over an hour after that UTC day ends.